**What does a full request body for a scheduled Claude agent look like?**

*New to Managed Agents. I have an agent and an environment and want it to run on a timer. Can someone show a complete body?*

In the Managed Agents beta of the Claude API, you create a deployment by posting JSON to `/v1/deployments`. This body schedules a daily order report:

```json
{
  "agent": {"id": "agent_011CZkYpogX7uDKUyvBTophP", "type": "agent"},
  "environment_id": "env_011CZkZ9X2dpNyB7HsEFoRfW",
  "initial_events": [
    {
      "type": "user.message",
      "content": [{"type": "text", "text": "Compile yesterday's orders into report.md."}]
    }
  ],
  "name": "Daily order report",
  "schedule": {"type": "cron", "expression": "0 9 * * 1-5", "timezone": "America/Los_Angeles"}
}
```

`agent` picks what to deploy, `environment_id` picks the container configuration for its sessions, `initial_events` holds the instruction each session receives, `name` labels the deployment, and `schedule` makes it recur. Substitute your own agent and environment IDs.